To resume an action that Claude Code has held at the prompt while accepting that auto mode's checks will be billed as token usage, press **Enter**. This is the continue option on the notice saying the session isn't eligible for uncharged classifier requests. Until you respond, the action stays unchecked and on hold. Afterward, Claude Code sends its own classifier requests for that action and for the remainder of the session, provided the API still accepts such requests.